Nadia has been on call for a payments team for two years. Every page begins the same way for her. She opens the alert, checks what shipped recently, and hunts for the right runbook, and she wonders whether an AI agent could do those opening steps before she has finished waking up.

Anthropic's agent-sdk-workshop repository has an exercise built around that routine. It is the SRE / Incident Response Agent breakout, kept in `02-breakouts/sre-agent`. Participants build an on-call assistant that investigates production alerts, correlates metrics with deploys, and walks through runbooks, which are the written step-by-step procedures for known incidents. The stated aim is to automate the first five minutes of incident response. The exercise works on mock data about a checkout service, so Nadia can try the idea on a prepared incident.